An account number vouches for bucket access, and a service principal vouches for key use. When reviewing an Enterprise Frontier Safeguards deployment (beta, Claude Platform on AWS), expect calls on your customer-managed key that your team didn't make to show `aws-external-anthropic.amazonaws.com` in `userIdentity.invokedBy`. Expect `AssumeRole` calls into the roles created for your S3 bucket to originate from the Anthropic account in your setup file, which is `804820989669` in files from the Claude Console. Anything else warrants contacting your Anthropic account team. Both checks run in your own AWS CloudTrail logs.